A security-training chatbot receives an assistant turn that contains a `fallback` block partway through, with some reasoning and a half-finished tool request ahead of it. The developer's rule has been to echo every turn back untouched so that Claude's reasoning stays valid, and it is unclear whether the rule fits this turn.

On the Claude API this turn is handled differently. From the first time it is sent back, the client should leave out these blocks when they come before the final `fallback` block:

- `thinking`
- `redacted_thinking`
- client-side `tool_use`
- unpaired `server_tool_use`

The `fallback` block itself stays where it appeared. This omission does not break the preserved-thinking check, which verifies replayed thinking blocks against the conversation before them. The chatbot should apply the filter as soon as it stores the turn, so the first replay already has the right shape.